Asking is the required step on two cloud offerings where Anthropic processes the data: zero data retention (ZDR, the Legacy arrangement) is provided to customers who request it. One offering runs on Google Cloud under the name Claude Models on Google Cloud (Anthropic managed). The other is Claude Platform on AWS, where enablement goes through your Anthropic account representative. The similarly placed Google managed offering and Amazon Bedrock follow their cloud providers' policies instead.